**Q: I want plain paragraphs from Claude, no markdown. What's the best way to word that?**

Describe the output you want instead of banning the one you don't. To control response formatting with modern AI models, Anthropic's article "Best practices for prompt engineering for 2026" (November 10, 2025) advises telling the AI what to do instead of what not to do. It gives a direct comparison.

Instead of:

```
Do not use markdown in your response
```

Try:

```
Your response should be composed of smoothly flowing prose paragraphs
```

This is the first of three format-control methods in the article. The other two are matching the style of your prompt to the output you want and stating your formatting preferences explicitly.